**Where does the failure come from if I strip `messages` out of a Claude request in Java: the SDK or the server?**

That depends on which Anthropic Java SDK method you call. Passing `JsonMissing.of()`, the SDK's marker for forcibly omitting a required body parameter, lets this Messages request build:

```java
MessageCreateParams params = MessageCreateParams.builder()
    .maxTokens(1024L)
    .model(Model.CLAUDE_OPUS_5_6)
    .messages(JsonMissing.of())
    .build();
```

Call `client.messages().create(params)` and you get an error from the Claude API. Give the same params to `createStreaming()` and it throws an exception because `messages` is omitted.

The other two required parameters in this example don't show that split. Omitting `model` or `maxTokens` makes both `create()` and `createStreaming()` throw an exception.